**We want a record of why each tool call was permitted or blocked in Claude Managed Agents. What should we log, and can we switch exhaustively on the values?**

Log `event.evaluation` from the tool-use events, specifically its `type` and `reason_code`. Those two values give you the audit trail for permission decisions. For example, a call that the server denies under the `auto` policy has `evaluation.evaluated_permission.reason_code` set to `'high_risk'` or `'indeterminate'`.

Avoid an exhaustive switch that throws on anything unexpected. Your client should tolerate a `type` or `reason_code` it doesn't recognize: branch on the values you know, and pass unknown ones through unchanged.